`app.getHostCapabilities()?.sandbox?.permissions` doesn't report camera or microphone features when an MCP App, an interactive interface in a Claude conversation, runs in Claude on mobile. The app should therefore skip that field as a precondition. It should call the browser API directly, for example `getUserMedia()`, and handle the case where access is refused. Android apps have no camera or microphone access, and on iOS the user has to allow it.